A platform engineer named Tomas keeps seeing the word `source` in two places while he sets up a plugin catalog for Claude Code, and he cannot tell whether they are the same setting.

They are two separate things in a Claude Code plugin marketplace, which is a catalog of plugins defined by a `marketplace.json` file. The plugin source sits inside each plugin entry of `marketplace.json` and says where Claude Code fetches that one plugin. The marketplace source is a different object that says where Claude Code fetches the marketplace file itself.

When Tomas moves a single plugin to a new location, he edits that entry's plugin source. When the question is where the whole catalog file comes from, he is dealing with the marketplace source, which he writes in settings or which Claude Code builds when he runs `claude plugin marketplace add`.